After the Claude API returns a 200 and begins streaming over server-sent events, an error can still arrive as an event in the stream. TypeScript SDK code catches it as `APIError`. Python SDK code catches `APIStatusError`, the same class that covers every error response. The C# SDK keeps the cases apart: stream error events are `AnthropicSseException` and error responses are `AnthropicApiException`. A C# clause meant to handle both kinds at once should catch `AnthropicServiceException`.